On day 29, a conversation record is still visible as an old version in the bucket of a houseboat-rental chat assistant. The developer suspects that expiry is broken.

This is how the Enterprise Frontier Safeguards (EFS) S3 template behaves. `TranscriptsExpiryDays` sets when files under `transcripts/` expire. Its default is "28", it takes a whole number from 1 to 28, and it should stay at the default unless Anthropic gives another number. An expired file first becomes a noncurrent version, and that version expires 3 days later. S3 rounds each step up to the next midnight UTC and removes expired files in the background, so removal can lag.

Files under `review-summaries/` use the same number of days. The exception is when `ReviewExpiryDays`, the expiry setting for review files, is shorter; summaries then follow that value.